**Our admin doubts what the Claude Office add-in stores locally. I believe he can look for himself without running any script. True?**

True. The folders that hold Claude Office add-in data are plain and readable without running anything, and the export-data guide in the claude-for-msft-365-install plugin suggests pointing a skeptical admin at them. On Windows, start at `%LOCALAPPDATA%\Microsoft\Office\16.0\Wef\webview2`. On macOS each app has its own container, and Excel's path is `~/Library/Containers/com.microsoft.Excel/Data/Library/WebKit/WebsiteData/Default`. Both export scripts, `export-addin-data.sh` for macOS and `export-addin-data.ps1` for Windows, also print these storage paths in their `--help` / `Get-Help` output.